A theatre's box-office assistant can issue ticket refunds, and the manager wants to click yes or no on each one. The Java agent already runs on the SDK's automatic loop, so the developer wonders where the question to the manager belongs.

This is human-in-the-loop approval. The Claude SDK tool runner (beta) covers many control needs, but approval is the exception: the recommended design is the manual agentic loop, in which the developer's own code calls the API and executes tools.

Staying on the runner is still possible. Put the check inside the refund tool's run function. The function asks the manager first, and on a refusal it returns a "user declined" result without issuing the refund. Claude receives that as the tool's result. This gate is the pattern that works in every SDK, whereas denying a call from the runner's loop works only in some.